A parent volunteer, Andre, opens a link posted in a neighborhood group. It leads to a Claude conversation that another user has shared publicly, and part of it strikes him as abusive. His first instinct is to take a screenshot and complain in the group, which does not bring the matter to Anthropic.

Anthropic offers two ways to report shared Claude content for blocking or removal. Andre can report it in-product by using the "report" button on the shared content itself. Alternatively, he can submit it through Anthropic's standalone reporting form. Both routes apply to all content within a shared Claude conversation, so it does not matter which part of the exchange troubled him. One caution applies: Anthropic may suspend the processing of notices from users who frequently submit manifestly unfounded ones, after giving a warning.